`com.anthropic:anthropic-java-google-cloud:3.27.0` is one of two dependencies that Java needs for the beta SDK client for Claude Models on Google Cloud (Anthropic managed). The other is `com.anthropic:anthropic-java:3.27.0`. Both can be declared in Maven or, as shown here, in Gradle:

```kotlin
implementation("com.anthropic:anthropic-java:3.27.0")
implementation("com.anthropic:anthropic-java-google-cloud:3.27.0")
```

Rust uses two Cargo commands, one adding `anthropic` with the `google-cloud` feature and one adding `tokio`:

```bash
cargo add anthropic --features google-cloud
cargo add tokio --features macros,rt-multi-thread
```